**A guard script that lives in the wrong place**

Dmitri's team keeps a hook in its repository that stops Claude from running destructive database commands. The team's cloud sessions run on Claude Code self-hosted runners inside the company network (public beta on Team and Enterprise plans), and those runners start with this option:

```
--trust-workspace false
```

That option ignores a repository's hooks, so a blocking hook stored only in the repository gives no protection on these runners. Before updating them to Claude Code v2.1.345 or later, Dmitri adds the hooks that block tool calls to managed settings. They go in the runner image's managed settings file. If the organization has server-managed settings, the hooks go there as well. He makes the change after trying the new version on one runner in a test environment and before updating the others.